**Are async tools a Messages API exclusive?**

*I've only seen them described with a hand-written loop, so I assumed that was the sole option.*

They're offered in two places, and the difference is who runs the tool loop. On the Claude Messages API, your application runs it: you answer a slow call right away with a `tool_result` marked `status: "running"`, run the work, track the running calls, wait, and send each result when it's ready. Async tools are also available in Claude Managed Agents, where Anthropic runs the tool loop for you. If you already have a loop of your own, the Messages API version lets a slow tool's calls run async in that loop. If you'd rather have Anthropic run the loop, look at Claude Managed Agents.